**Where would I see that Anthropic has banned one of my customers, and can I set that status myself?**

Look at the customer's Claude API user profile, the record Anthropic uses to tell that end customer's traffic apart. Its `enforcement_status` and `enforcement_actions` fields show the restrictions or bans that Anthropic has open on the profile. You can't set them: Anthropic fills them in itself, so leave them out of your create request.

The same goes for `programs`, which is easy to confuse with those two. It reports the end customer's status in each Anthropic program that the API covers, such as the Cyber Verification Program. Attribution doesn't use `programs`, and it also stays out of the request.